A person clicking through an application by hand may well finish sooner than an AI agent doing the same steps. That gap shapes which jobs to hand to Claude: pick ones where speed isn't critical, such as automated software testing or gathering information in the background, and keep them inside a trusted environment. The limitation behind this advice is the latency of Claude's computer use tool, which might be too slow when compared with regular human-directed computer actions.